**Am I right that the Lusha plugin's outreach-sequence writes messages for contacts I already have, rather than finding new ones?**

You have it right. In the Lusha plugin from the Claude marketplace, `outreach-sequence` drafts personalized B2B outreach for contacts that the user already has. Its output is Email 1, optionally Email 2 and Email 3, and LinkedIn copy. Two inputs feed the drafts: Lusha buying signals, and a positioning brief from the plugin's `outreach-research` component, which records what your company sells, to which personas, with what proof and against which competitors. Building a targeted list of contacts is handled by a different component, `prospect`.